The progress checklist in Claude Tag is a single message that Claude updates as it works through a longer task in a thread. Claude edits the message in place, and those edits send no notification. To follow progress, a user looks for items ticked off since the last check. Alternatively, the user can say in the request that they want a message at the bigger decision points, and Claude will post one in the thread.